**Troubleshooting `org:admin` access tokens for the Claude Admin API**

These entries apply when you obtain an admin access token through the `ant` CLI with `ant auth login --profile admin --admin` and export it to `ANTHROPIC_AUTH_TOKEN`.

**The sign-in fails with `This organization doesn't allow signing in without an API key`.**
Run the sign-in commands again, replacing `--admin` with `--scope "org:admin"`:

```bash
unset ANTHROPIC_API_KEY
ant auth login --profile admin --scope "org:admin"
export ANTHROPIC_AUTH_TOKEN=$(ant auth print-credentials \
  --profile admin --access-token)
```

A token obtained this way manages the organization, but it can't be used to call Claude.

**Requests worked earlier and now return 401.**
The exported token is short-lived, and nothing refreshes the value held in the environment variable. Start by repeating the `export` command, which fetches a new token if the old one has expired. Should the 401 responses continue, sign in again with the same `ant auth login` command that you used before, and then repeat the `export`. If your organization needed `--scope "org:admin"`, that is the form to reuse.

**The token is exported, but the SDK or CLI isn't sending it.**
Check whether `ANTHROPIC_API_KEY` is still set in the shell. While it is, both tools send the API key and ignore the token. Unset it, and the exported token goes out on every call from that shell regardless of the active profile.

**A key works on some endpoints but not on service accounts, federation issuers, or federation rules.**
Those endpoints take only an `org:admin` access token. Sensitive actions in a Claude Console organization, inviting a member among them, have the same restriction by default.